Searching `response.content` for `fallback` blocks misses sticky turns, and evidence that a backup model ran does not show that it answered, since it may refuse as well. Attributing a Claude Fable 5.2 reply under the Claude API's beta `fallbacks` parameter therefore takes two tests in the Python SDK:

```python
served_by_fallback = (
    any(entry.type == "fallback_message" for entry in response.usage.iterations or [])
    and response.stop_reason != "refusal"
)
if served_by_fallback:
    print(response.model)
```

When both pass, `response.model` names the model that served the response. The marker behind the first test is the `fallback_message` entry among the usage iterations.